**The values of `stop_reason.type`**

`stop_reason.type` explains a `session.status_idle` event, which Claude Managed Agents (beta) emits when the agent has stopped and awaits input. Each value calls for a different response:

- `end_turn`: the agent completed its turn, or you interrupted it. Send a `user.message` once there is more to do.
- `requires_action`: at least one tool call, for example a custom tool call or a confirmation request, needs your answer. Answer every blocking call.
- `budget_reached`: the list cost tracked for the session hit its budget. Change the budget or remove it.